`*.example.com`, used as an `allowed_hosts` entry on a Claude Tag Bundle credential, matches each host under `example.com` at any depth and leaves out `example.com` itself. A plain entry works differently: `api.example.com` matches that one host. The Claude Tag API, in beta for Claude Enterprise organizations only, refuses a lone `*`. It also refuses a `*.` entry that spans hosts of unrelated owners, with `*.com` and `*.github.io` as examples.